An auction house's cataloging system has four needs: show descriptions as they're written, process thousands of archive lots in bulk, reuse a style guide file across calls, and stop paying full price for the same long instructions each time.

Claude Platform on AWS has a feature for each:

- **Live text:** full SSE (server-sent events) streaming delivers real-time responses.
- **Archive lots:** batch processing accepts batch requests for high-throughput workloads.
- **Style guide:** the Files API uploads a file that can then be referenced across requests.
- **Repeated instructions:** prompt caching covers tools, system prompts and message history, reducing latency and cost. The 5-minute TTL (cache lifetime), the 1-hour TTL and automatic caching are all available.

The endpoints are the same as on the first-party Claude API. Messages API and Files API calls must carry the `anthropic-workspace-id` header.